# True or false: five claims about Managed Agents skills

Skills in Claude Managed Agents are reusable, filesystem-based resources that give an agent expertise in a domain. Test each claim before reading its answer.

**"Skills are generally available."** False. They are in beta, and the beta header is `managed-agents-2026-04-01`.

**"Only the Claude API offers them."** False. Amazon Bedrock, Claude Platform on AWS, and Claude Models on Google Cloud (Anthropic managed) carry the beta as well. On Amazon Bedrock, skills come from folders, without the Skills API or a GitHub repository.

**"Haiku models can run an agent with skills."** True for two IDs. The supported models, grouped by family, are:

- Haiku: `claude-haiku-5-5`, `claude-haiku-4-5-20251001`
- Sonnet: `claude-sonnet-5-6`, `claude-sonnet-5-5`, `claude-sonnet-5`, `claude-sonnet-4-6`
- Opus: `claude-opus-5-6`, `claude-opus-5-5`, `claude-opus-5`, `claude-opus-4-8`, `claude-opus-4-7`, `claude-opus-4-6`, `claude-opus-4-5-20251101`
- Fable: `claude-fable-5-2`, `claude-fable-5-1`, `claude-fable-5`
- Mythos: `claude-mythos-5-2`, `claude-mythos-5-1`, `claude-mythos-5`, `claude-mythos-preview`

**"An extra skill takes no context window."** False. Every skill you add brings instructions and metadata that occupy a modest part of the session's context window.

**"The number of mounted skills affects startup."** True. The session's sandbox takes longer to start as more skills are mounted. For example, an agent whose only job is Word documents can be given Anthropic's pre-built `docx` skill and go without `pptx`, `xlsx` and `pdf`. The rule is to attach only the skills that each agent's task requires.